**Does the memory tool tie into the prompt cache?**

*Maybe a silly question, but "memory" and "cache" sound like close relatives. If I give Claude the memory tool through the Claude API, does it hook into prompt caching somehow, or need separate cache settings?*

The names are similar, but there is no special link. Memory is a standard client tool with no special caching interaction, which puts it in the same group as the bash and text editor tools. Treat it like any other entry in your `tools` array. A `cache_control: {"type": "ephemeral"}` marker on the last tool caches the definitions up to that point, and modifying tool definitions invalidates the tools, system and messages caches.